**The `--load-baseline` file: accepted formats**

The file given to the MCP Inspector's `--load-baseline` flag is read before any connection is made. Two JSON shapes work: the CLI's `{ "result": … }` envelope, and the bare load-test summary printed by mcpdo (the Inspector front end that runs against an open connection inside its daemon) or by a piped run. Two cases are rejected with exit `1` and the code `load_baseline_invalid`: a file that isn't a summary, and a summary from a run that stopped early.